# How to set a team baseline before moving to unified Claude

Unified Claude brings chat and Claude Cowork into one conversation, and spend in a Claude Enterprise organization on usage-based billing may change with it. A baseline gives you a starting picture of a team to compare later numbers against. You need the Owner or Primary Owner role. Only the Primary Owner can turn on the Analytics API and create its key.

1. **Check how spend is distributed.** Look at spend concentration in the Analytics dashboard, then at the Usage page, where month-to-date spend and spend limit status sit next to each other for every member. You'll see whether a smaller set of people accounts for the spend, and who they are.
2. **Export the spend report.** This CSV from the dashboard reaches up to 90 days back. Note the team's spend, requests, tokens, and models.
3. **Pull activity from the Analytics API.** Record conversations, files uploaded, artifacts created, and connector use by day.
4. **Run a smart report on chat.** It shows the kinds of output the team produces and the spend tied to each. Smart reports are off by default and shouldn't be used for individual performance evaluation or employment decisions.

After the move, compare the same members. Take daily spend before and after from the API's usage and cost data (beta). Use activity data to learn how much of their unified Claude activity is chat and how much is sessions (cloud sessions and the Cowork desktop app). Then consult the "How agentic is their work?" chart (beta) for a view across products.

Be careful with the Top connectors and Top skills cards in that comparison. They don't yet include "Chat and Cowork unified", the line where most of a moved member's chat and Cowork usage is reported.